**Q: To keep history tidy, I drop `thinking` blocks before resending the assistant turn. They only hold short summaries under `between_tools`, so nothing's lost, right?**

More is at stake than the summary you see. With `thinking: {"type": "between_tools"}` on Claude Sonnet 5.5, there's no up-front thinking, but the model still writes notes between tool calls. A note longer than a sentence or two is returned as a `thinking` block, and the block shows you a summary of it.

When that block goes back to the Claude API, Claude Sonnet 5.5 receives the full note it originally wrote, not the shortened version. Stop filtering these blocks out. Send each one back unchanged, along with the rest of the assistant turn.